Maintaining a LlamaIndex application for a museum's exhibit notes, an engineer wants Claude to do the reasoning and write the answers. She needs the exact import path and model identifier rather than a guess.

The Claude Cookbook recipe "Multi-document agents" (published March 2, 2024) uses Claude Opus 5.5 as its LLM. In Python, the model is created from the `Anthropic` class in `llama_index.llms.anthropic`:

```python
from llama_index.llms.anthropic import Anthropic
llm = Anthropic(model="claude-opus-5-5")
```

The identifier for Claude Opus 5.5 here is `claude-opus-5-5`. To reach this point, the recipe installs `llama-index-llms-anthropic` and sets the `ANTHROPIC_API_KEY` environment variable. The resulting `llm` object is then assigned to `Settings.llm` and also passed to each document's ReAct agent, so the engineer creates it once and reuses it.